**An MCP prompt's description in Claude Code**

The description of an MCP prompt, a saved message offered by an MCP server, is shown in Claude Code next to the prompt in the list of commands that opens when you type `/`. In the MCP Python SDK, the description is the docstring of the prompt function. This docstring therefore appears beside `book_team_meeting` in the list:

```python
@mcp.prompt()
def book_team_meeting(day: str) -> str:
    """Book the team meeting. Give the day as a date like 2027-03-01."""
```